Legal Builder Hub is a plugin listed in the Claude marketplace at claude.com/marketplace/plugins/legal-builder-hub. It finds community legal skills, evaluates them, and installs them. A security review gate comes before installation, so the review takes place before anything lands in the user's environment. The listing summarizes the plugin this way: "Finds, evaluates, and installs community legal skills — with a security review gate before anything lands in your environment."